**Can Claude Enterprise just store our OAuth URLs somewhere, so we leave both `.well-known` documents untouched? The MCP server is behind an MCP tunnel.**

Yes, with a connector setting named **Tunnel OAuth configuration**. The setting holds the URLs, so the authorization server's metadata and the MCP server's `/.well-known/oauth-protected-resource` both stay as they are.

It works with dynamic client registration or with your own OAuth client. When the Owner turns it on, the form selects **Your own OAuth client**.

Plan for one cost: the setting requires a new connector, which means that members who were already connected have to connect again. The authorization server also still needs its own route through the tunnel.